**I'm new to this. I sent Claude a batch of comments to moderate and got back violations with just an `id`. How do I know which comment each one means?**

The `id` corresponds to the message's position in the batch. When the prompt tags each comment as `<message id={idx}>` using Python's `enumerate`, the ID is the list index, so you can use it to look up the original text. With `user_comments` as the list you sent to the Claude API and `response_obj` as the parsed JSON reply:

```python
for violation in response_obj["violations"]:
    print(user_comments[violation["id"]])
    print(", ".join(violation["categories"]))
    print(violation["explanation"])
```

A violation with an `id` of 2 refers to `user_comments[2]`, the third comment. Do the lookup against the same list, in the same order, that you used to build the prompt.